**Q: I'm playing with the virtual microphone sample in the Zoom plugin and wondering, what happens when my audio file runs out? And what if I never give it a file?**

In the `VirtualMic` example for the Windows Video SDK, from the Zoom plugin in Anthropic's knowledge-work-plugins repository, you choose a PCM file with `SetAudioFile()`. When a read returns no data, the send loop rewinds with `clear()` and `seekg(0)` and reads again, which loops the file:

```cpp
if (!hasData) {
    m_fileStream.clear();
    m_fileStream.seekg(0);
    m_fileStream.read(buffer, BYTES_PER_CHUNK);
    hasData = m_fileStream.gcount() > 0;
}
```

File reading happens only under `m_fileStream.is_open() && m_fileStream.good()`. If no stream is both open and good, as when no file was set, the loop generates a 440 Hz sine wave (the note A4) instead:

```cpp
GenerateSineWave(buffer, SAMPLES_PER_CHUNK, 440);
```